**Surely a mounted file keeps the ID from my upload, and if Claude Managed Agents did make a copy, it would eat into my storage allowance?**

Neither assumption holds. When you mount an uploaded file in a Claude Managed Agents session (beta), a new `file_id` is created, and it references the instance of the file inside that session. The ID from your Files API upload and the ID of the session's copy are therefore two different values.

Those session copies do not count against your Files API storage limits, so mounting a file doesn't use up more of that allowance.

The field name varies by SDK language: `fileId` in Java, `fileID` in PHP, `FileID` in C# and Go, and `file_id` in Python.